Narrowing Claude Enterprise skill usage to part of the organization is done with `dimension:value` pairs. Two pairs that name the same dimension match either value (OR), while pairs that name different dimensions must all hold (AND). A request carries no more than 100 of them. Each pair is sent as its own `filter[]` query parameter, for example `filter[]=rbac_group_id:{id}`, to the Claude API's beta endpoint `GET /v1/organizations/analytics/skills`, using an API key that has the `read:analytics` scope.